**Q: We're choosing between LiteLLM and Cloudflare AI Gateway to sit in front of Claude Desktop. Will either one pass along what MCP tool search sends?**

Both do, with one condition for LiteLLM. In Claude Desktop on 3P (third-party deployments), MCP tool search loads MCP tool schemas on demand, and sessions that use it send `tool-search-tool-2025-10-19` in the `anthropic-beta` header along with `tool_reference` content blocks. LiteLLM in passthrough mode forwards `anthropic-beta` headers and `tool_reference` content blocks. Cloudflare AI Gateway forwards both as well.

For LiteLLM, that statement covers passthrough mode specifically. Tool search is also only one of the gateway requirements for Claude Desktop, so check the others too, such as forwarding `cache_control` and streaming responses without buffering.